The chronology skill in the litigation-legal plugin of Anthropic's anthropics/claude-for-legal repository addresses use restrictions on discovered documents beyond England and Wales. For the US, it says that protective orders and Rule 26(c) may impose restrictions similar to the implied undertaking, the England and Wales limit confining disclosed documents to the proceedings in which they were disclosed. Its instruction is "Check the order." For other jurisdictions, the skill says similar restrictions commonly apply, and its instruction there is "Check the local rule."